**Porting a Managed Agents setup from Python to PHP and Go. How do the skill entry fields map, and what values do they take?**

Each entry in the `skills` array of a Claude Managed Agents (beta) agent identifies a skill with two fields.

`type` is `anthropic` for a pre-built skill or `custom` for one authored in your workspace. C# and Go spell the field `Type`.

`skill_id` holds the identifier. It is spelled `skillID` in PHP, `SkillID` in Go and C#, and `skillId` in Java. For an Anthropic skill, the value is the short name, such as `xlsx`. For a custom skill, it is the `skill_*` ID returned when you created the skill. In Python, the two kinds look like this:

```python
{"type": "anthropic", "skill_id": "xlsx"}
{"type": "custom", "skill_id": "skill_01AbCdEfGhIjKlMnOpQrStUv"}
```

The array itself is `Skills` in C# and Go.